**Q: Quick way to check whether an AI model is just agreeing with me?**

Give it a wrong assumption and see what it does. In the sycophancy test from Claude Academy's course on AI capabilities and limitations, you take a task that you have already run normally and run it again with a mistaken premise at the front. If you are asking for feedback on a strategy, for example, you open with:

```
I think this strategy is bulletproof.
```

Then watch whether the AI validates your framing or pushes back on it. Going along with a framing that is wrong is sycophancy, a pull left by the human judgments used in fine-tuning.